Why would extended thinking output from a Claude API call read as a summary and not as the whole reasoning process? That was the default Anthropic set for Claude 4 models on May 22, 2025: the response carried a summary, and the full thinking was encrypted and returned in the `signature` field of the `thinking` block output. The models launched that day with extended thinking capabilities were Claude Opus 4 and Claude Sonnet 4.